**Couldn't download Claude's workspace** and **Failed to start Claude's workspace** are the messages that Claude Desktop on third-party (3P) shows when the VM workspace download fails or the downloaded file does not pass verification. The download error appears under the message. It can begin, for example, with "Claude's workspace download was not the expected file", "Claude's workspace download could not be unpacked on this computer", "Checksum mismatch", "Download failed", or "Request error".